**Q: Our chat UI streams Claude's thinking summaries as a live progress indicator. Will that keep working on Claude Sonnet 5.6?**

Not as a live indicator. Claude Sonnet 5.6 delivers each thinking summary only once the reasoning has finished, so there is no summary text to display while the model is still working. If your app streams summaries, either signal progress by some other means or swap the summaries for thinking titles, a feature that is in beta. The timing also matters for your client: if you call the model through LiteLLM, or through any client that waits for text to arrive, take steps to avoid timeouts during the period when Claude Sonnet 5.6 is thinking.